**Q: When Claude fetches a page through the API, can I see which address it pulled and when?**

Yes, both are in the response. With the beta Claude Messages API (`POST /v1/messages`), a `web_fetch_tool_result` block that isn't reporting an error contains a `web_fetch_result` block. Its `url` field is a string holding the address. Its `retrieved_at` field is an ISO 8601 timestamp of when the content was retrieved, but it can be null, so test for that before you parse it as a date. The third field, `content`, is a nested block of type `document` rather than a plain string, which means you go one level deeper to reach the fetched material.